**Giving an existing tool-using app access to webpages**

An application that already sends its own tools to the Claude Messages API doesn't have to remove them to add browsing. One more item in the `tools` array is enough on the configuration side, and the user's message must describe a task that involves webpages. A supported model such as `claude-opus-5-6` then answers with at least one browser member call, for example `navigate`, and the `stop_reason` is `tool_use`. The item to add enables the browser use tool:

```python
tools=[{"type": "browser_toolset_20260801"}]
```